# Briefing: Anthropic's May 2026 update on Claude Opus cybersecurity partners

**What was published.** On May 21, 2026, Anthropic released the article "How our partners are putting Opus to work for cybersecurity". When Claude Security launched in public beta, Anthropic had shared a set of technology and services partners building on Claude Opus. The May article reported that several of their offerings were now live.

**Anthropic's argument.** AI is changing how quickly vulnerabilities are found and exploited. Anthropic held that the clearest response is for security teams to put highly capable models to work on their own defenses. Partners matter, in its account, because the fastest path to adoption differs from team to team. Some teams may use Claude directly, some through a platform they already run, and some through a services partner who knows their environment.

**How the work was grouped.**

| Area | Partners |
|---|---|
| Testing offensively at scale | Wiz, Palo Alto Networks, CrowdStrike |
| Closing the gap between finding and fixing vulnerabilities | Accenture, TrendAI, Deloitte |
| Deploying governed AI into production | PwC |

**What was still in progress.** BCG, Infosys, and SentinelOne were also building defensive cyber offerings on Claude Opus at that date, and Anthropic said it would share more on each as they became available.

**The common base.** According to Anthropic, every offering it described runs on the same underlying Claude Opus capability, which has three parts: reasoning about code, understanding which exposures translate into real-world risk, and sustaining long agentic workflows.